**Our Go team has to serve a `self_hosted` environment. Do we really write the polling loop, session setup and tool execution ourselves?**

Usually not. For Claude Managed Agents (beta), the Go SDK includes `EnvironmentWorker`, as do the Python and TypeScript SDKs. It polls for work, sets up each session and runs the tool calls from start to finish, and it manages the `AgentToolContext` (the session's tool context) and the toolset automatically. That makes it the right pick in most cases.

It is one of three helpers in those SDKs, each giving a different level of control. The other two do less on purpose: the work poller (`environments.NewWorkPoller()` in Go) hands you claimed sessions, and the session tool runner (`client.Beta.Sessions.Events.NewToolRunner()` in Go) runs tool calls for one session.